**Discord only lets people message my bot if they share a server with it. Why does `/discord:configure` still push me to lock the allowlist?**

The `/discord:configure` skill, in the Discord plugin for Claude Code, acknowledges that Discord already gates who can reach a bot, and it names two mechanisms: the shared-server requirement and the Public Bot toggle. Its position is that these are "not a substitute for locking the allowlist."

The allowlist is the plugin's own defined list of permitted senders. The skill's stated reason for switching from `pairing` to `allowlist` is so that nobody else can trigger pairing codes, and it has Claude offer `/discord:access policy allowlist` once everyone who should have access is listed.